Noor, a music teacher with no engineering background, has built a lesson-booking site with an AI coding tool. Every button does what it should, so she assumes the site is safe as well.

Anthropic's Founder's Playbook for AI-native startups says that conclusion does not follow: "agentic coding tools generate code that works, not code that is inherently secure." Function is easy to judge, because a feature either works or it doesn't. Security vulnerabilities are invisible until they are exploited, so no natural feedback loop alerts a first-time founder that something is wrong.

The playbook names this challenge "insecure by inexperience": founders who rush applications to market without first understanding fundamental security principles expose their users to preventable risks. Noor's clicking through the site tells her only that it functions. The playbook calls for a security review before any user touches it.